JAKALA, a data and AI company headquartered in Milan, reported changes in team time, productivity, and delivery speed after adopting Claude. Anthropic's case study says about 70% of senior team time was redirected from data assembly, reporting, and other systematic work to higher-judgment client work, while overall team productivity rose about 30%. Production agents also began shipping into client environments in weeks, whereas JAKALA's first agent had taken a quarter.